**Q: Got an unfamiliar stop reason, `schema_enforcement_failed`, from the Claude API. Meaning?**

It means the output didn't match your schema. `schema_enforcement_failed` is a new stop reason, the value that tells you why a response ended. It can occur on responses that use structured outputs or strict tool calls, and it applies to models later than Claude 5.5. Such stops are rare.

Prepare for it before you switch models. Add handling for `schema_enforcement_failed` wherever your code branches on the stop reason, so that it doesn't treat a nonmatching output as valid, and update your SDK. Anthropic's guidance on troubleshooting structured outputs and on nonstandard keywords is also worth reading before the move.